**Tokens mean nothing to me yet. I can count characters, though. How many fit in Claude Fable 5.1?**

Roughly 2.5 million Unicode characters. Claude Fable 5.1 has a context window of 1M tokens, and on the current tokenizer (the component that splits text into tokens) that amount corresponds to about 2.5M characters, or about 555k words.

Watch out for older conversion figures in tutorials. The current tokenizer was introduced with Claude Opus 4.7, and models before it fit about 750k words into 1M tokens. Applying that older ratio to Claude Fable 5.1 would overstate how much text you can send. All of these numbers are approximations, so leave some margin when your input is near the limit.